Consider a request that combines screenshots with a long written report and asks for an analysis. Both kinds of input are accepted within a context window of 1M tokens, while the reply comes back as text only and can run to 128K tokens at most on the synchronous Messages API. Those are the capabilities of Claude Mythos 5, which requires verification through an Anthropic program.